A media planner at a retail brand waits most of a week for her agency to report which ads are working, and she wonders whether any agency has shortened that wait. Anthropic's case study of JAKALA, a data and AI company headquartered in Milan, gives one example. On client accounts running JAKALA's hybrid agent model, in which Claude-based agents work with human teams, the campaign-optimization cycle compressed from 5 to 7 working days to under 24 hours.

The old loop on a complex multi-channel account involved pulling data from 8 to 12 systems, consolidating it by hand, running scenarios, building a deck and presenting it. Under the newer arrangement, agents built on the Claude Agent SDK connect to the client's ad accounts, flag anomalies and propose specific actions. A human pod handles review, approval and execution.